**Q: I assumed Claude needs a special system prompt, or some kind of "writing skills" skill, before it can author an Agent Skill for me. Where do I get one?**

You need neither. Claude models handle the Skill format and structure natively, so a plain request is enough. After working through a BigQuery analysis with Claude, for instance, you could say:

```text
Create a Skill that captures this BigQuery analysis pattern we just used. Include the table schemas, naming conventions, and the rule about filtering test accounts.
```

The result is properly structured content for `SKILL.md`, the Skill's main file, with appropriate frontmatter and body content.